**Simple plan for my Managed Agents client: for `auto` tools, send a confirmation on every call just to be safe. Any downside?**

Yes, some of those confirmations will fail. When the server denies a call under `permission_policy: { type: 'auto' }`, sending `user.tool_confirmation` for it returns a 400. The configured policy doesn't tell you whether a particular call needs an answer, but each event does. Check `evaluated_permission === 'ask'`, which covers `always_ask` tools as well as `auto` calls on which the server reached no determination, and which leaves out server-denied calls. A TypeScript condition for this:

```ts
const needsAnswer =
  (event.type === 'agent.tool_use' ||
    event.type === 'agent.mcp_tool_use' ||
    event.type === 'agent.custom_tool_use') &&
  event.evaluated_permission === 'ask'
```